A travel planner edits itinerary files and looks up festivals and opening hours on the web. Old file views can go as the session lengthens, but the developer needs the web findings to stay, since the final itinerary draws on searches made near the start.

Tool result clearing, the `clear_tool_uses_20250919` strategy of context editing on the Claude API (beta), removes the oldest tool results first, which would put those early searches at risk. Its `exclude_tools` option solves this. The value is a list of tool names, and the tools on that list are excluded from being cleared. For a search tool whose `name` is `web_search`, the Python SDK request looks like this:

```python
response = client.beta.messages.create(
    model="claude-opus-5-6",
    max_tokens=4096,
    messages=messages,
    tools=tools,
    betas=["context-management-2025-06-27"],
    context_management={
        "edits": [
            {
                "type": "clear_tool_uses_20250919",
                "exclude_tools": ["web_search"],
            }
        ]
    },
)
```